A developer learning an unfamiliar codebase, or anyone who wants to see the reasoning behind a change as well as the change itself, can select the Explanatory output style in Claude Code. The work proceeds as it would under Default. What's added are brief `Insight` blocks in the conversation, placed before or after the related code, that say why Claude chose as it did.